`capability_access_all_ga`, as the action of an `organization` permission on a Claude Enterprise custom role, grants every stable product feature, meaning each one not labeled beta or research preview. `capability_access_all` grants every product feature. The Admin API lists either blanket grant as one unexpanded row, so count it as covering all that its variant describes. Neither includes model access, the `permission_`-prefixed admin-panel permissions, or `inference_hooks_inspection`, which a role holds only through a row naming it.

```json
{
  "type": "rbac_role_permission",
  "resource": {
    "type": "organization",
    "organization_id": "12345678-1234-5678-1234-567812345678"
  },
  "action": "capability_access_all_ga"
}
```